`create_file_with_content` and `get_file_content` are Zoom MCP tools that depend on `docs` scopes, which are permissions contained in the access token. According to the MCP troubleshooting guide in the partner-built Zoom plugin for Claude, `create_file_with_content` requires `docs:write:import`, and `get_file_content` requires `docs:read:export`. The guide lists both under scope issues, for the case where one of these tools fails on scope.